After cloning a client's repository, a consultant named Felix starts Claude Code and is asked to approve something before he can carry on. The project's settings add extra request headers, among them `Authorization`, and he hadn't seen such a request on other projects.

The headers come from `ANTHROPIC_CUSTOM_HEADERS`. Claude Code 2.1.251 (August 28, 2026) made that variable require approval when two conditions hold. First, it comes from managed settings or project settings. Second, it sets a credential, org/tenant, routing, or API-behavior header, with `Authorization` and `Host` as examples.

Felix's case meets both: the value sits in project settings and sets a credential header. He opens the project's settings, reads the headers it defines, confirms with the client that they are intended, and then approves. Administrators who ship such headers through managed settings should expect the same approval step.